To post only on routes it created itself, Anthropic's Slack bridge for Claude Managed Agents signs each route when a session starts and checks the signature before any message goes out. `src/agent.ts` stores the HMAC, using a key derived from `SLACK_SIGNING_SECRET` that stays inside the bridge, and `src/managed-agents-webhook.ts` recomputes it for a constant-time comparison. Signing just the channel and thread would not do, because people able to forge metadata can also read it and could copy the value to a different session. The session ID is therefore signed too, and the result is saved as `slack_route_sig`.